**I assumed each teammate in a Claude Code agent team gets its own worktree, so two of them can safely edit the same file. Right?**

No. Agent teams, which are experimental and disabled by default, don't place teammates in worktrees, the separate git checkouts that give a session its own copy of the files. What teammates do get is communication: they message each other directly, and they share a task list provided they have the Task tools. Since nothing isolates their edits, divide the work by file. Give every teammate ownership of a different set of files, for example one handling the frontend directory while another handles the database migrations.